In Claude Managed Agents (beta header `managed-agents-2026-04-01`), `tools` is a top-level array in the JSON body of `POST https://api.anthropic.com/v1/agents`. It sits next to `name` and `model` and defines the tool configuration at the moment the agent is created. A raw HTTP body with all three fields looks like this:

```json
{
  "name": "Restricted Agent",
  "model": "claude-opus-5-6",
  "tools": [
    {
      "type": "agent_toolset_20260401",
      "default_config": { "enabled": true, "permission_policy": { "type": "auto" } },
      "configs": [
        { "name": "web_fetch", "enabled": false },
        { "name": "web_search", "enabled": false }
      ]
    }
  ]
}
```